"I'm stuck on my research", "what should I work on", "I have an idea for a project", "help me evaluate this project" and "I need strategic advice about my research" are the sample requests tied to one skill in Anthropic's bio-research plugin (repository anthropics/knowledge-work-plugins). They illustrate its intended uses: pitching a new research idea, working through a project problem, evaluating project risks, planning research strategy, navigating decision trees and choosing a scientific problem. The skill whose description names these triggers is scientific-problem-selection.